A logistics company runs its dispatch assistant on Claude through Microsoft Foundry. When a request is refused, the team wants a second model to try it, and a colleague who works with the Claude API directly says the server can handle that automatically.

The colleague means server-side fallback, in which the API retries a refused request on another model by way of the `fallbacks` parameter. It is not available on Microsoft Foundry. The feature is in beta on the Claude API and on Claude Models on Google Cloud (Anthropic managed), and a Foundry request that sets `fallbacks` gets a 400 `invalid_request_error`.

On Foundry, the retry has to happen on the application's side. The dispatch team has two options: use client-side fallback, or write its own retry logic that resends a refused request. In both cases the requests leave `fallbacks` out.